**Question: Beginner here. After I send a PDF up to Claude's API from Python, where do I find its ID, and can I see how big it came out?**

Both values are on the object that the upload call returns. In the Claude Files API, `client.files.upload()` gives back an object whose `id` is the file ID and whose `size_bytes` is the size in bytes:

```python
import anthropic
from pathlib import Path

client = anthropic.Anthropic()

uploaded = client.files.upload(
    file=("report.pdf", open("report.pdf", "rb"), "application/pdf"),
)
# or: client.files.upload(file=Path("report.pdf"))
print(uploaded.id, uploaded.size_bytes)
```

The tuple holds the filename, the content and the content type, while the `Path` form reads the file for you. Keep `uploaded.id`, since Messages API content blocks take it as `file_id`. You need Python SDK 0.124.0 or later, with no beta header.